Connecting Claude to Wolfram Alpha in Python takes a way to URL-encode queries, a way to make HTTP requests, a way to print JSON, and a Claude API client. Those jobs fall to `urllib.parse`, `requests`, `json` and the Anthropic Python SDK's `Anthropic` class in the Claude Cookbook recipe on the Wolfram Alpha LLM API, published April 3, 2024. Every message call there runs on `claude-haiku-5-5`, stored as `MODEL_NAME`.

```python
from anthropic import Anthropic
import json
import requests
import urllib.parse

MODEL_NAME = "claude-haiku-5-5"
client = Anthropic()
```